The regex variant of Claude Platform's tool search tool, identified as `tool_search_tool_regex_20251119`, has Claude 4.5 and later models construct regular-expression patterns to find tools in a catalog. The patterns are Python `re.search()` patterns, not natural language, and matching is case-insensitive. For example, `"get_.*_data"` matches tools such as `get_user_data` and `get_weather_data`. A pattern can be at most 200 characters long.

```json
{"type": "tool_search_tool_regex_20251119", "name": "tool_search_tool_regex"}
```